Pointing a Zoom Video SDK program on Linux at `lib/zoom_video_sdk` can be done in the CMake build itself by setting RPATH, the library search path stored with the program. The Zoom plugin's Qt5 dependencies guide (knowledge-work-plugins repository) shows this block for `CMakeLists.txt`:

```cmake
# Set RPATH
set_target_properties(${PROJECT_NAME} PROPERTIES
    BUILD_RPATH "${CMAKE_SOURCE_DIR}/lib/zoom_video_sdk"
    INSTALL_RPATH "${CMAKE_SOURCE_DIR}/lib/zoom_video_sdk"
)
```

One identical path goes into both properties, `BUILD_RPATH` and `INSTALL_RPATH`.